Plugin authors who want a working Model Context Protocol (MCP) configuration to look at have three samples. A REST API with token auth is shown in `http-server.json`, a hosted Server-Sent Events (SSE) server with OAuth in `sse-server.json`, and a local stdio server in `stdio-server.json`. They ship in `examples/` with the mcp-integration skill, part of the plugin-dev toolkit for developing Claude Code plugins.